Switching between her editor and a separate window to see what an AI assistant changed is wearing Ingrid down. She writes front-end code in VS Code, her pairing partner uses Cursor, and both want proposed edits to appear where the code is.

The Claude Code VS Code extension, identified as `anthropic.claude-code` and also installable in Cursor, brings inline diffs, @-mentions, plan review, and conversation history into the editor. To set it up:

1. Open the Extensions view with `Cmd+Shift+X` on Mac or `Ctrl+Shift+X` on Windows/Linux, search for "Claude Code", and install it.
2. Open the Command Palette with `Cmd+Shift+P` or `Ctrl+Shift+P`.
3. Type "Claude Code" and select **Open in New Tab**.

Ingrid can use the extension with a Claude subscription, an Anthropic Console account, or a third-party provider.